The `fields` component of a Zoom Team Chat chatbot card displays key-value pairs in columns. For formatting these pairs, the Zoom plugin's message card reference recommends keeping keys concise and values informative, and it warns against making keys too long. It contrasts two versions of the same item, the first recommended and the second discouraged:

```javascript
{ "key": "Status", "value": "Active" }
```

```javascript
{ "key": "The current status of the request", "value": "Active" }
```